A nightly grading script for a Claude-powered homework-explainer app crashes now and then with a JSON parse error. The grading prompt ends with "respond with only JSON", and the failures come when the explanation quotes the student's question.

The grading call here is an eval judge, a second Claude call that returns a score and a short explanation. Free-text JSON fails on unescaped quotes in that explanation often enough to matter. The judge call should use structured outputs on the Claude API: the request sets `output_config.format` with a JSON schema describing the verdict, in this case the score and the explanation. A schema makes the parse deterministic when the response's `stop_reason` is `end_turn`. That condition matters, so the script can check `stop_reason` before parsing the verdict.